**Q: So my agent built a report during its session, which is great, but I have no idea how to get it onto my machine. Where does the agent need to put it?**

Have it write the report to `/mnt/session/outputs/`. In Claude Managed Agents (beta), listing and downloading the files scoped to a session retrieves what the agent wrote to that directory. From C#, list them by session ID:

```csharp
var files = await client.Beta.Files.List(new() { ScopeID = session.ID, Betas = ["managed-agents-2026-04-01"] });
```

Then iterate `files.Paginate()` and fetch each downloadable file with `client.Files.Download(file.ID)`. Telling the agent in your message to save its deliverables under `/mnt/session/outputs/` puts them where this listing picks them up.